**Q: `usage.iterations` in the Claude beta Messages API: what's in it?**

It is a per-iteration breakdown of token usage, typed as `BetaIterationsUsage` or null inside the `BetaUsage` object. Each entry stands for one sampling iteration and has its own input and output token counts and cache statistics. Entries are told apart by their `type`.

There are four kinds of entry:

- `BetaMessageIterationUsage`: usage for a sampling iteration.
- `BetaCompactionIterationUsage`: usage for a compaction iteration.
- `BetaAdvisorMessageIterationUsage`: usage for an advisor sub-inference iteration.
- `BetaFallbackMessageIterationUsage`: usage for the fallback-model attempt of a server-side fallback request.

Check `type` before interpreting an entry's counts, since the four kinds measure different operations.